`source` is the field of a Claude Code `Interrupt` hook's input (v2.1.335 or later) that says who ended Claude's turn. It takes three values. `user` covers a person stopping the turn, and also any request that doesn't identify its sender, such as an Agent SDK `interrupt()` call. `session` means that Claude in another session stopped it. `system` applies when a hook, plugin, permission check, or service is responsible, for instance a PermissionRequest hook that sets `interrupt` to `true`.